**Someone told me that forwarding a domain with Domain for Anything by WeInc costs nothing, as long as I sign up for an account. Is that true?**

That's right. The Domain for Anything plugin needs a WeInc account, and you can create one free at the moment Claude asks you to sign in. WeInc's listing says that forwarding your domain to any link is free, so sending it to a Linktree or a Notion page carries no charge from the plugin. One feature is treated differently: putting your WeInc website on your own domain is part of WeInc's Starter offering.